A single `catch` clause is enough to handle every exception that the Anthropic C# SDK raises on its own behalf, because anthropics/anthropic-sdk-csharp gives all of them one common ancestor. The clause doesn't cover the types kept outside on purpose, such as `ArgumentException` or `OperationCanceledException`. The shared ancestor sits in the `Anthropic.Exceptions` namespace and is named `AnthropicException`.

```csharp
using Anthropic.Exceptions;

try { await client.Messages.Create(parameters); }
catch (AnthropicException error) { Console.WriteLine(error); }
```